If a Claude Code plugin agent keeps being dispatched for situations it was not meant for, the thing to compare is the list of scenarios in its body against what it can really do. Rewriting the scenarios to fit the agent's actual behavior is the repair. The agent triggering guide in the plugin-dev plugin's agent-development skill gives this under the heading "Agent triggers in the wrong scenarios".